An email address outside the company's domain won't do for this application on Claude Platform, and neither will an individual account. The person who submits signs in with a work address on the company's own domain. That person also holds a particular role in the applying organization, plus the same role in every organization that Anthropic's Verification Portal already links to it. For Enterprise Frontier Safeguards (EFS, in beta), the role is Organization Admin.